**Connection and Capabilities pages**

**Connection** and **Capabilities** are two pages of the Enterprise Admin Console for Claude Desktop 3P, under **Organization settings > Desktop 3P**.

**Connection** holds the inference provider, authentication, request headers, models, cost-estimate rates, and **Desktop sign-in**.

**Capabilities** holds Unified Claude and Code, allowed folders and hosts, permission modes, tool policy, the built-in browser, users' own skills and plugins, skill scanning, Design and Slides, organization instructions, and **Claude.ai data import**.